Priya's help-desk app already edits Zoom users, and now her manager wants it to show whether a colleague is available. She assumes the editing permission covers every kind of lookup too.

The lists in the Zoom plugin's classic OAuth scopes reference (anthropics/knowledge-work-plugins) show a gap. The scopes `user:write` and `user:write:admin`, named permissions an app requests, do include many read APIs: Get a user, List users, Get user settings, Get user permissions, Get user summary and Get a user's token. Three read APIs are missing from both lists: Get a user presence status, Get meeting summary templates and Get Meeting Template detail. These appear under `user:read` and `user:read:admin`. The write scopes list Update a user's presence status but not the call that reads it, so Priya adds a read scope alongside her write scope.